Once a server-side fallback model has answered a turn, you may want it to answer the rest of the conversation as well. The existing thread can't switch, because Claude message threads (the Messages API beta behind the `message-threads-2026-08-12` header, which holds conversations on the server) keep one model each. Start another thread instead, with two differences from the original create request. The `fallbacks` field is left off, and `model` is set to the fallback model. Its name comes from the response that fell back, in the `fallback_message` entry of `usage.iterations`.